The key set of a self-hosted Claude Managed Agents deployment goes into Keycloak's identity provider entry and is also imported as a **JSON Web Key Set** on a client's **Keys** tab, paired with **Signed JWT** under **Credentials**. That client is the deployment's client. It allows the deployment's identity provider, enables no flow other than **JWT Authorization Grant**, and has **Client authentication** turned on. For its ID, pick a value different from the deployment's issuer URL.